**Q: I handle our budget, so bear with me. If we link billing in Tines 3B, I'm figuring our Anthropic commitment and all our credits apply, and the Tines subscription lands on the same bill. Is that how it goes?**

Only the first part holds. With linked billing in Tines 3B, a beta feature under which Anthropic bills you for your Claude usage in the product, you can use an existing Anthropic commitment or pay as you go. Not every credit applies, because some credits can't be used. The subscription is also apart from that bill: any subscription Tines 3B charges is billed separately. Linking is available if Anthropic bills your Claude Platform organization directly.